**I can't find Permission mode in Claude's Chat. What decides whether it asks before changing Microsoft 365 stuff?**

If your message box shows **Chat** and **Cowork**, a conversation that you start in **Chat** has no **Permission mode** setting, so nothing is missing. In that conversation, Claude follows the Microsoft 365 connector's **Tool permissions**, which are the per-tool settings for the connector.

To review them, go to claude.ai/customize/connectors/yours, select **Microsoft 365**, and find **Tool permissions**. Select **Needs approval** for the tools that make changes, or **Blocked** to turn a tool off. A tool set to **Always allow** can be used without asking until you select **Needs approval** again.